At an insurance company, Claude Code traffic reaches Amazon Bedrock through a proxy, and new hires keep asking why they can't sign in with the company login they use for everything else. Mei, the administrator, wants them to authenticate through that same identity provider.

Claude Code 2.1.336, dated December 3, 2026, added identity provider sign-in for an Amazon Bedrock proxy in organizations managed in Anthropic's Enterprise Admin Console. It takes two steps, in order. First, an admin registers the `/gateway-sign-in/callback` address. After that, each user starts Claude Code and runs:

```
/login
```

Registration is the precondition, so Mei has to finish it before she tells developers to run `/login`. The addition was specific to Enterprise Admin Console organizations, and a developer can run `claude --version` to see whether 2.1.336 or later is installed.